Lights and thermostats in a smart-home assistant are controlled through `client.beta.messages.toolRunner()`, a helper in the beta namespace of the Anthropic TypeScript SDK, while chat replies come from `client.messages.stream()`. Its developer wants to see response headers for both and copies the `.asResponse()` call that worked after `client.messages.create()`. It can't be called on either helper.

The reason is the return type. `.asResponse()` belongs to `APIPromise`, the promise that most SDK methods return and that exposes the raw `Response` from `fetch()`. Helpers such as these two don't return an `APIPromise`.

Each helper has its own route to the headers:

- For `client.messages.stream()`, call `.withResponse()` on the stream that it returns.
- For `client.beta.messages.toolRunner()`, use SDK middleware.

The assistant therefore needs `.withResponse()` for its chat path and middleware for its device-control path.